**Package install can't reach its registry in a Claude Code cloud session**

When the setup script of a Claude Code cloud session exits with an error at a package install, check whether the package registry is permitted. What decides this is the environment's network access level, the setting that controls internet access for sessions. Public registries are blocked if the level is **None**. To give most package managers the access they need, use **Limited** and check the **Allow package managers** option. Once the cause is fixed, a new session runs the setup script again.